**Our process lives in Google Drive, Gmail and Google Calendar. Will I have to export files by hand for any workflow Claude designs?**

Not necessarily. If your workflow pulls data from Google Drive, coordinates through Gmail, or checks Google Calendar, enable those MCP connections before you start working on solutions with Claude in Claude.ai. MCP connections link Claude to your data sources. With them enabled first, Claude can design workflows that access your systems directly rather than requiring manual file exports. To see which connections are available for nonprofit tools, visit the MCP directory.